The MCP connector connects Claude to remote Model Context Protocol (MCP) servers without a separate MCP client, and it is in beta on every model. Three platforms offer it through two APIs: the Claude API, Claude Platform on AWS and Claude Models on Google Cloud (Anthropic managed) each support it in the Messages API and in Managed Agents. On those platforms both routes have beta status and cover all models.